**I've added the Brek - Hotel Wholesale Booking plugin to Claude. I'm assuming I can pay for the room right there in the chat once I've picked one. Correct?**

No, payment happens on brek.com. Brek's listing in the Claude marketplace says the plugin lets you search hotels, compare public and private wholesale rates, and book on Brek with transparent markups. It also names four things that take place on Brek's own site: "Exact private prices, sign-in, payment, and booking are completed securely on brek.com." In practice you use the plugin to search and compare, then go to brek.com to sign in, see the exact private price, pay and complete the reservation.